A gardening newsletter tool drafts articles with Claude Fable 5.1. Its developer runs a find-and-replace script on ornate phrases afterward, yet drafts still read as long and dense.

Prompting addresses this earlier. For Claude Fable 5.1, an instruction that defines the anti-pattern called mannered prose helps. Mannered prose puts metaphor and flourish in place of direct, literal statement. The instruction goes in a user message, which is preferred, or in the system prompt. A full definition can begin like this:

```text
Mannered prose substitutes metaphor and flourish for direct statement. Instead of "a parameter worth varying," the mannered writer produces "a dial worth turning."
```

It can end with "When a literal phrase is available, use it."

If the developer wants a single line in each drafting request, "Please remove all mannered prose." also tends to work.